A product engineer at a travel startup has a booking tool that annoys users in two ways. Either the assistant questions them about seats, rooms and phone numbers before anything happens, or the tool fails at the last step because one detail is missing.

Elicitation, a client feature of the Model Context Protocol (MCP), removes that trade-off. It gives an MCP server a structured way to gather information on demand. The server does not have to require everything up front or fail on missing data, because it can pause its operation and request specific inputs from the user.

Her booking server can start with the flights and the hotel, then ask for the airplane seat preference, the room type or a contact number when it needs them to finalize the booking. The client presents the request, the user answers, and the server continues processing with the new information.